**Session override got the file path as its system prompt**

*I thought `@path` worked anywhere in a stdin body for the `ant` CLI. On `ant beta:sessions create` I set `agent.system` to `"@./prompt.txt"`, and that exact text was sent. What went wrong?*

You hit an exception. Normally `ant` replaces a string that starts with `@` with the named file's contents. A stdin body can't do that for some nullable strings nested inside an object, and `agent.system` on `beta:sessions create` (the beta Managed Agents sessions command) is one of them. The path goes out as plain text.

Pass the whole object as a structured flag, where the reference does load. Add this to your command, with your agent's ID in place of the dots:

```sh
--agent '{type: agent_with_overrides, id: ..., system: "@./prompt.txt"}'
```